A freight logistics firm runs Claude Managed Agents on Amazon Bedrock and wants its shipment-tracking agent in Terraform. A developer borrows a colleague's configuration written for the Claude API, which declares `anthropic_beta_agent` and `anthropic_beta_memory_store`.

Those are the wrong types for this platform. The beta Anthropic Terraform provider has a separate set for Managed Agents on Amazon Bedrock, and a Bedrock configuration uses only these: `anthropic_beta_bedrock_agent` for the agent, `anthropic_beta_bedrock_memory_store` for a memory store and `anthropic_beta_bedrock_memory` for a memory.

The provider block changes as well. It sets `platform = "bedrock"`, `aws_region` and `aws_account_id`, and it omits `organization_id`. The developer unsets `AWS_BEARER_TOKEN_BEDROCK`, since the provider stops otherwise, and runs Terraform as an IAM role instead of an IAM user. Arguments for each type come from its Terraform Registry page.